A research assistant building a dashboard for interview recordings needs to show which files belong to a particular Zoom Scribe batch job, and he is unsure whether that needs a separate call. The Zoom AI Services API has a dedicated endpoint for it.

The AI Services reference in the Zoom plugin, a partner-built Claude plugin in Anthropic's knowledge-work-plugins repository, lists `GET /aiservices/scribe/jobs/{jobId}/files` with the summary "List Batch Job Files". Its operation ID is `listBatchJobFiles`. The path extends the single-job path with `/files`, so he needs the job's identifier to fill the `{jobId}` placeholder. Added to the base URL `https://api.zoom.us/v2`, the request reads:

```
GET https://api.zoom.us/v2/aiservices/scribe/jobs/{jobId}/files
```